The `user_code` in Zoom's Device Authorization Flow is the short code that a browserless device shows on its display. In the Zoom plugin's OAuth flows guide, the device tells the user to go to zoom.us/activate and presents the code, with `ABC-DEF` as the sample value. The user opens that URL on a phone or computer, enters the code and clicks "Allow".

```javascript
console.log(`\nGo to: ${verification_uri}`);
console.log(`Enter code: ${user_code}\n`);
```